# Engineering newsletter: who was affected by Claude Platform's early January 2027 changes

Anthropic announced several Claude Platform changes in the first week of January 2027. This digest sorts them by reader.

**For owners of scripts that use API keys.** A default changed on January 7, 2027. API keys stopped being able to perform sensitive actions in a Claude Console organization by default, and inviting members was named as an example of such an action.

**For organization administrators.** Also on January 7, 2027, the Admin API gained the ability to manage admins. The change covered most Claude Console organizations, which is not the same as all of them.

**For members who own plugins.** A third January 7, 2027 change concerned member-owned plugins that update by syncing from Git. Those updates became able to wait for their content scan. During the wait, the member kept the version already in hand.

**For Apple platform developers.** January 5, 2027 brought new model access. Apps for iOS and macOS that use App Attest could, from that date, call Claude Opus 5.6 and Claude Fable models.

**For consumers of the Compliance API.** The user preferences endpoint, a beta endpoint of the Compliance API, changed on January 5, 2027. It began withholding saved instructions for some members. The word "some" limits the scope: the announcement did not describe withholding for every member.